Two conditions must both hold for Anthropic's human review to be off for a Workspace: the Workspace's setting is `disabled`, and Anthropic's approval still stands. The setting itself can be read with the Anthropic Terraform provider, provided `efs-2026-10-01` is in `betas`. It appears as a `type` string that is either "disabled" or "enabled", nested in the read-only attribute `items.inference_data_privacy.human_review` of the `anthropic_beta_workspaces` data source.